DejaVu Serif Bold for headers and DejaVu Sans for body text is the font pairing of a warm, vibrant presentation theme inspired by golden hour sunsets. Anthropic publishes that theme in its anthropics/skills GitHub repository as part of the theme-factory skill, where it goes by the name Sunset Boulevard.